**Q: I added the webhook URL and token from Claude to our GitLab project by hand. Which events should it send, and when will our plugin marketplace actually update?**

Turn on **Push events** for that webhook and save it. Once it's saved, your organization's plugin marketplace on claude.ai (the repository of plugins you sync through **Organization settings**) syncs whenever someone pushes to the project's default branch.

Pushes to other branches don't start a sync, since organization sync reads only the default branch. You add this webhook manually, under **Settings > Webhooks** in GitLab, when the GitLab access token lacks permission to create it and Claude shows **Finish webhook setup in GitLab**. GitLab support for marketplace sync runs through GitLab configurations, which are in public beta.